**Elastic and Elastic Attack Discovery**

Elastic, described as "the Search AI company" in the Powered by Claude directory on claude.com, offers a unified platform for search, observability and security built on Elasticsearch. Its product Elastic Attack Discovery uses Claude to analyze alerts in a customer's environment and identify threats. The listing, which is tagged Cybersecurity and Data and analytics, says more than half of the Fortune 500 rely on Elastic's distributed, open, cloud-ready solutions.